When Anthropic has verified a developer's identity, that developer's plugin can appear in the Claude marketplace with the developer tier Verified, since Verified plugins are those that come from such developers. One finance listing that shows this tier is the ORTEX plugin, made by ORTEX, which supplies the company's proprietary stock and financial data inside Claude and is led by short interest.